Mei manages platform operations at a company where delivery pipelines, Git-driven deployments, security and cloud spending all land on her desk. Before she adds another tool to Claude, she wants to know whether it handles only builds or reaches across the rest of her responsibilities too.

The Claude marketplace listing for the Harness plugin describes a broad scope. By the listing's account, the plugin covers numerous resource types across four areas: CI/CD (continuous integration and delivery), GitOps (operations driven from Git), security, and FinOps (managing cloud spending). The listing says "numerous" and gives no exact count of resource types.

All of this happens through conversation, according to the listing. Mei would ask Claude for what she needs in any of those four areas, for example a check on cloud costs, and Claude acts directly on Harness.